A non-lawyer who wants to accept or decline a contract renewal, including by sending a non-renewal notice or letting an auto-renewal run past the cancel-by date, is to be asked first whether an attorney has reviewed the step. Only an explicit yes lets Claude continue. To learn the user's role, Claude checks the `## Who's using this` heading in `~/.claude/plugins/config/claude-for-legal/commercial-legal/CLAUDE.md`. This gate is written into the renewal-tracker skill of the commercial-legal plugin in Anthropic's claude-for-legal repository.